A platform engineer is building a small status script for his team's agent sessions. Knowing that a session is waiting is not enough for him. He wants to know what it is stuck on, and how far along a job is when it has been split into many pieces.

Claude Code 2.1.162 added `waitingFor` to the output of this command:

```bash
claude agents --json
```

The `waitingFor` field shows what a waiting session is blocked on, such as a permission prompt, so his script can report the reason.

Progress had been handled one release earlier. Since Claude Code 2.1.161, rows in `claude agents` show `done/total` before the detail when work is fanned out, and peek shows the longest-running item.